Three days pass without a completed daily re-read of Security posture activities: where should the next one begin? Since more than a day has elapsed, count 15 days back from the latest recorded start of a completed daily re-read. An integration with no start on record has a different option and can reach as far back as it needs, as Anthropic's Compliance API Activity Feed retains activities for 6 years. Either way, the chosen time goes in `created_at.gte`.